The fair-use gate, Step 3 of send mode in the ip-legal takedown skill from Anthropic's claude-for-legal repository, walks the sender through four factors. Purpose and character asks whether the use is commercial or transformative, or is criticism, comment, news reporting, teaching, scholarship or research. Nature of the copyrighted work asks whether it is factual or creative, published or not. Amount and substantiality asks how much is used and whether it is the heart of the work. Effect on the market asks whether the use substitutes for the original or harms a derivative market.